The value `2026-10-21` appears in the example curl call that lists Claude Academy enrollments through the Claude API. It is sent with the option `-H 'anthropic-version: 2026-10-21'`, alongside an `Authorization: Bearer` header holding an Admin API key scoped to `read:academy`. The header that carries the date is `anthropic-version`, an optional string for the beta List Academy Enrollments endpoint at `GET /v1/organizations/academy/enrollments`. Access to that endpoint is limited to Claude Enterprise organizations; Claude Platform (Claude Console) organizations and those with HIPAA readiness enabled are excluded.